An internal runbook that mentions the proxy image of a Claude Enterprise MCP tunnel is only correct for one version, because the name changed. Suppose a team keeps its research preview install running beside a new install while it replaces the tunnel. Both have a proxy image, under different names. On the old install, built from the research preview's Helm chart 2, the image is `mcp-proxy`. On the new install, which runs the current release, the image is `tunnel-gateway`.